**Why can't I switch off Anthropic Human Review?**

*I assumed the Compliance API was an optional extra, so we never enabled it. Now my change to disable Human Review on a workspace gets refused. Related?*

Yes, directly. For a platform offering Enterprise Frontier Safeguards (EFS), the Compliance API is a prerequisite for two workspace changes: turning EFS on and turning Anthropic Human Review off. As long as the Compliance API is off, Anthropic refuses either one.

Turn on the Compliance API first, then repeat the change. If you're refused again, check which workspace you're editing, because the Default Workspace accepts neither change.